A technical writer has restyled the headings in a long manual generated from JavaScript and plans to add a contents page at the front. She wonders whether her redefined headings need anything extra for that page to work.

They do. In the `docx` library, when Word's built-in heading styles are overridden, each needs an `outlineLevel` inside its `paragraph` settings so the table of contents works correctly. The docx-js.md tutorial from the Resume Generator demo in Anthropic's claude-agent-sdk-demos repository counts from zero: `outlineLevel: 0` for H1, `outlineLevel: 1` for H2, continuing the same way for deeper levels.

```javascript
{ id: "Heading2", name: "Heading 2", basedOn: "Normal", next: "Normal", quickFormat: true,
  run: { size: 28, bold: true, color: "000000", font: "Arial" },
  paragraph: { spacing: { before: 180, after: 180 }, outlineLevel: 1 } }
```

She adds 0 to her "Heading1" style and 1 to "Heading2".